`contentBlock.text()` is the Anthropic Java SDK accessor for the optional text block inside one content block of a `Message`. Since the value is optional, code reads it with `ifPresent`, and `textBlock.text()` then gives the text to print. Looping over `message.content()` applies this to every block of Claude's reply. `IO.println` is the JDK 25 form; earlier JDKs use `System.out.println`.

```java
message.content().forEach(contentBlock ->
    contentBlock.text().ifPresent(textBlock -> IO.println(textBlock.text())));
```